A source address alone doesn't prove that a request reaching your AI security server came from Inference hooks (Claude Enterprise only), because Anthropic sends other outbound traffic from the same ranges. Keep verifying signatures, and treat a firewall allowlist as a way to narrow exposure. When writing that allowlist, avoid Anthropic's inbound ranges, which leave some of the needed addresses out. The correct entries come from the outbound IP ranges: `160.79.104.0/21` and `153.61.216.0/21`.